**`onMeetingStatusChanged`**

`onMeetingStatusChanged(MeetingStatus status, int iResult)` is the method through which a listener derived from `IMeetingServiceEvent` learns of meeting status changes in the Zoom Meeting SDK for Windows. The example listener in the Zoom plugin's zoom-meeting-sdk-windows skill reacts to three values. `MEETING_STATUS_CONNECTING` means the application is joining, `MEETING_STATUS_INMEETING` means it is in the meeting and is the point at which raw data capture is started, and `MEETING_STATUS_ENDED` means the meeting is over.

```cpp
void onMeetingStatusChanged(MeetingStatus status, int iResult) override {
    if (status == MEETING_STATUS_CONNECTING) {
        if (onMeetingJoined) onMeetingJoined();
    }
    else if (status == MEETING_STATUS_INMEETING) {
        if (onInMeetingCallback) onInMeetingCallback();
    }
    else if (status == MEETING_STATUS_ENDED) {
        if (onMeetingEnded) onMeetingEnded();
    }
}
```